"Now we ask whether there is a better way to reach the outcome." That question had replaced an older practice at one investment firm, where the work used to consist of building expert systems and teaching staff to automate their existing processes. The firm is Balyasny Asset Management (BAM), and the speaker was its Chief AI Officer, Charlie Flanagan, who attributed the shift to AI agents. Anthropic published his remarks in an interview on September 17, 2026.